A brewery-tour booking service stores its reference data as YAML files, and its developer has been running command output through a separate JSON-to-YAML converter. The `ant` CLI, the Claude API's command-line tool, makes that converter unnecessary through `--format yaml`:

```bash
ant models retrieve --model-id claude-opus-5-6 --format yaml
```

```yaml
type: model
id: claude-opus-5-6
...
```

For a list command or a stream, the items or events come out as one YAML list that a YAML parser can read. One combination behaves differently. If `--raw-output` is added, strings selected by `--transform` (a GJSON path that filters the response) print as plain lines, not as a YAML list:

```bash
ant beta:agents list --transform name --format yaml --raw-output
```

That suits a quick list of names from the beta agents resource. When the result must load as a YAML list, she leaves `--raw-output` off.